**Why a Claude Opus 5.6 reply can still exceed a strict limit**

A reply from Claude Opus 5.6 may run over its word count even after length instructions are in the system prompt, if staying under would mean dropping safety information. Anthropic's sample word-limit prompt asks for that tradeoff explicitly. The same prompt settles how long a limit applies: a maximum attached to a single request governs that one reply, while a maximum set for the entire conversation stays in force until the user requests something longer.